`Importevent` and `Quickaddevent` are two Zoom Calendar API operations that add an event to a specified calendar, in addition to the plain insert on `/calendars/{calId}/events`. `Importevent` imports an event, and `Quickaddevent` quick-adds one. Each is a POST on its own subpath, as listed in the Calendar reference of the partner-built Zoom plugin in anthropics/knowledge-work-plugins.

```
POST /calendars/{calId}/events/import     Importevent
POST /calendars/{calId}/events/quickAdd   Quickaddevent
```